**`onMeeting` (Zoom Apps SDK)**

`onMeeting` is the Zoom Apps SDK event for meeting lifecycle changes, such as a meeting starting or ending. Its event object has an `action` field whose values include `'started'` and `'ended'`; the events reference in the partner-built Zoom plugin leaves that list open-ended. The listener is added after `zoomSdk.config()` succeeds, with `onMeeting` listed in the `capabilities` array.

```javascript
zoomSdk.addEventListener('onMeeting', (event) => {
  // event: { action: 'started' | 'ended' | ... }
});
```